**Claude's connectors tab: adding Vercel**

**Claude's connectors** is the tab where an admin adds Vercel to Claude Tag. It is found under **Organization settings > Claude Tag > Claude's connectors**. Click **Add**, select **Vercel**, fill in the connect form, and click **Connect** to save the connector. Check the intended reach before that last click, because the first credential added for a service from this tab is on in every workspace and channel once saved.